A clinic student who graduates or withdraws mid-semester has cases that need to be passed on, and a professor at the end of term has an entire cohort to offboard. One skill covers both situations: the student can run it on that student's own cases, and the professor runs it to orchestrate the whole cohort's departure. That skill is `/semester-handoff`, part of the legal-clinic plugin in Anthropic's anthropics/claude-for-legal repository.